Eight tools come with the Claude marketplace integration for asking Vee about people and work data. Two of them, `aggregate_metric_values` and `list_analytic_object_property_values`, have names ending in `_values`. The remaining six are named as searches: `search_metrics`, `search_analytic_objects`, `search_dimensions_for_metric`, `search_dimensions_for_analytic_object`, `search_filter_dimension_members` and `search_analytic_object_properties`. This set of tools is listed under Visier, which needs a Vee subscription.